MagicSchool puts every model through extensive red-teaming, that is, adversarial testing, before it goes into the K-12 platform, according to Staff Data Scientist Chris Rohlfs. Asked why the company chose Claude Haiku 4.5 as its moderation judge, he said that for student-facing tools, where the stakes are highest, Claude has consistently been the strongest choice. He credited this most notably to its high performance against MagicSchool's safety benchmarks.